Before adding a puzzle-making tool to Claude, Anselm, a branch librarian who prepares handouts for a weekend club, wants to know who is behind it and whether anyone has checked that the developer is who it claims to be.

The Claude marketplace listing for Crossword Puzzle Maker answers both questions. It says the plugin is made by Pagespool, and under "Developer tier" it shows Verified. The marketplace defines the label this way: "Verified plugins come from developers whose identity Anthropic has verified." What Anselm learns from the tier, then, concerns the developer's identity, which Anthropic has verified for Pagespool. He finds the tier near the "Add to Claude" link on the listing, along with a "Learn more" link about it.